The billing project for Workforce Identity on Vertex AI in Claude Desktop on 3P (third-party) is set under a key whose name does not mention billing: `inferenceVertexWorkforceUserProject`. Three more Connection keys complete the Workforce Identity group. The OIDC identity provider (IdP) goes in `inferenceVertexWorkforceOidc`, the sign-in flow in `inferenceVertexWorkforceAuthFlow`, and the audience in `inferenceVertexWorkforceAudience`. Every key in this group carries the badge for Admin Console deployments.